The charts and diagrams that Claude places inside its replies respond to interaction and fit the exact question asked, which a static image wouldn't do. The explanation lies in how they're made: Claude uses HTML, the material web pages are built from, and does not produce a photo or an illustration. These HTML-built outputs are known as custom visuals, a beta feature in Claude chat and Cowork on web and desktop.